A data engineer moved her team's issue tracker last month, yet Claude keeps pointing to the old one in new Claude Code sessions. She suspects an outdated note and wants to remove it herself.

The note is probably in auto memory, where Claude saves things such as where to find information outside the project. On her machine these files are plain markdown, and she can edit or delete them at any time. From inside a session she runs:

```text
/memory
```

The command lets her browse the memory files and open them. If the list includes an option named **View memories**, selecting it shows the saved memories and lets her delete them. She can correct the tracker address in the file or remove the memory altogether.